A platform administrator runs several scripts that fire automatically around developers' Claude Code sessions. She suspects some of them print far too much, and when one stalls on prompt submission she has been disabling them one at a time to find the culprit.

These scripts are hooks, and Claude Code 2.1.280 (September 22, 2026) made both problems easier to trace. It added hook output sizes, along with the number of oversized outputs saved to a file, to the `hook_execution_complete` OpenTelemetry event. She can read those values in her telemetry to spot noisy hooks.

For the stalls, the same release improved the UserPromptSubmit hook timeout notice and the debug log so that both name which hook command timed out. On 2.1.280 or later she can read the command's name there and skip the trial and error.